A team running a news-digest service in Java lets its operations staff control tracing through environment variables. One developer needs to fix a single tracing setting in code, and she wants everything else the operations staff configured to stay in force.

The Anthropic Java SDK supports this through `OpenTelemetryOptions`, the object holding a client's OpenTelemetry settings. Starting from `OpenTelemetryOptions.fromEnv()` keeps the options that the client's `fromEnv()` read. She copies them with `toBuilder()`, changes what she needs, and passes the result to the client builder's `.openTelemetry(...)` method:

```java
import com.anthropic.core.opentelemetry.OpenTelemetryOptions;

var envOptions = OpenTelemetryOptions.fromEnv();
var client = AnthropicOkHttpClient.builder()
    .fromEnv()
    .openTelemetry(envOptions.toBuilder()
        .tracerProvider(tracerProvider)
        .build())
    .build();
```

Her one change here is the tracer provider, a `tracerProvider` object that the service built earlier. The remaining settings come from `envOptions`, so they still reflect what was read from the environment.